**Q: AgentPhone messaging is just plain one-to-one text, correct? No pictures or groups?**

It does more than that. The messaging capability of AgentPhone, the Claude marketplace connector that gives AI agents their own phone line, both sends and receives messages, and it supports threads, replies, media and group chats. Its messaging tools include `send_message`, `get_messages`, `get_conversation` and `list_conversations`. An agent uses these through tool calls with full conversation context. AgentPhone's listing says the product is built for two-way conversation, so that an agent can read an incoming text thread, understand it and respond in context.